**The life cycle of `lessons.md` in Anthropic's On-Call Kit**

Anthropic's On-Call Kit (the GitHub repository anthropics/oncall-kit) is an unmaintained reference implementation for putting Claude in a team's incident channel. Its file `templates/lessons.md` is the template for what the kit calls "the living incident log."

Three parties shape the log. Phase 1 of oncall-setup, the kit's guided setup, seeds it from the team's own incident history. From then on, rule 8 of the kit's CLAUDE.md has Claude append to it after every incident without asking. Humans prune it whenever they like.

Entries run newest first, beneath a one-line `Status:` banner that is kept current. That banner is the resume point: a person or a fresh session that opens the file should know where things stand after reading the first five lines. The template therefore has Claude update the banner each time it adds an entry.

The log holds three kinds of entry. The incident entry is the default and covers a resolved incident or a hypothesis that died. The investigation entry preserves the trail of a long or inconclusive investigation. The GOTCHA one-liner records a surprise from a tool or environment that does not count as an incident.

Entries can also leave the log through "Graduation." Either of two conditions triggers it: a tag (the `#` label naming a failure class) collects 3 entries with the same mechanism, or an entry stops being a story and becomes a procedure, meaning a checklist someone could follow cold. The material is then promoted by PR into that failure class's reference file, under CLAUDE.md rule 9, and a single pointer line replaces the entries. The promotion is logged as an entry of its own, and the reference file's provenance points back to the log.